Picture being halfway through a feature in Claude Code when the context window, the limited space for Claude's working memory, is nearly full. The job is unfinished, and Claude still needs what it has learned about this feature. Wiping the session with `/clear` would leave no memory of that work. A summary frees room and carries the relevant points forward, at the risk of losing some details. The rule of thumb for this case is to run `/compact`.